**`streaming()` on the Java tool runner**

Calling `streaming()` on a tool runner in the Anthropic Java SDK yields one `StreamResponse` for each turn of the exchange with Claude. The tool runner is the SDK helper that executes tools, and it continues doing so in this mode. Two failure cases are handled differently. A tool call that `max_tokens` cut off is skipped. A tool call whose input is invalid JSON is run anyway, so the tool itself must check its input.

```java
toolRunner.streaming() // one StreamResponse per turn; tools still run
```